**Q: Claude Code went down a wrong path for a few turns. My understanding is that /rewind is the cheaper way to drop them than /compact. True?**

True. Lydia Hallie's August 14, 2026 article on Claude Code sessions recommends running `/rewind` to just before the unwanted turns instead of `/compact`. The difference comes from the prompt cache, which holds the processed state of the conversation and must match from the very start of a request forward. Rewinding only cuts turns off the end, so everything before them is still cached and the rewind costs nothing. Compacting rewrites the whole conversation as a shorter one, so it always costs something.